With `sshHostProgramsPreinstalled` on, Claude Desktop runs the remote server and Claude Code for SSH remote sessions from `/usr/libexec/claude-desktop-ssh` on a Linux host, and the app's version decides which copies it takes. Claude Desktop 19.39161.1 or later also accepts older copies. Earlier versions need exactly one version of each program. Claude Desktop starts the preinstalled Claude Code with its background updates turned off.